**Q: I've read a fair number of CLAs. I assume the patent termination clause in claude-tag-plugins also fires on a counterclaim, not only on a fresh lawsuit?**

It does. Section 3 of the claude-tag-plugins Individual Contributor License Agreement (CLA) v2.2 covers any entity that institutes patent litigation against the Contributor or any other entity, and it expressly includes a cross-claim or counterclaim in a lawsuit. The trigger is an allegation that the Contribution, or the Work it went into (a product Anthropic owns or manages), constitutes direct or contributory patent infringement.

When that happens, any patent licenses granted to that entity under the agreement for that Contribution or Work terminate as of the date the litigation is filed.